**Some of my simulator events have no device ID at all. Is my collector dropping the field?**

Probably not. On Claude Code's `claude_code.host.mobile_simulator.action` OpenTelemetry event (v2.1.213 or later), which records actions handled by Claude Desktop's built-in iOS Simulator tools, `sdk_host.device_id` is absent when Claude Desktop found no device for the call. It is also absent on some actions, such as `build`.

When present, the attribute identifies the device that the call targeted, such as a simulator's unique device identifier (UDID) in uppercase. Its companion `sdk_host.device_id_kind` says what kind of identifier it is, for example `"udid"`. A separate attribute, `sdk_host.device_specified`, is `"true"` when the call named a target device and `"false"` when it didn't.